# Why a whole folder turned read-only in Claude Desktop

`~/Work` turns read-only when a read-only entry such as `~/Work/%X%/a` contains a variable that the device has not set or does not support. SSH hosts count as unsupported for any `%VAR%`. With the variable at the very start of the entry, all allowed folders turn read-only. Claude Desktop v3.6556.1 (2026-10-22) introduced this; such entries had been ignored before. The exception is a variable set only by another operating system: an entry with `%APPDATA%` still does nothing on macOS or an SSH host. The managed key involved is `allowedWorkspaceFolders`.